Overloading `_meta`, the per-request metadata field of the Model Context Protocol (MCP), was a risk that SEP-2575 (created 2025-06-18) listed among its open questions. The proposal had moved handshake-negotiated values into `_meta` and asked at what point top-level fields should be added again. It offered one possible distinction: required protocol-level fields such as `protocolVersion` might better live at the top level, while optional or extension-provided values stay in `_meta`. This was a suggestion for discussion, and the current MCP specification states the actual requirements.